**Finding the place in the Console to add a customer's bucket**

To attach Example Co's bucket for Enterprise Frontier Safeguards (EFS) without writing code, go to https://platform.claude.com/data-controls/retention and make sure **Organization** is the selection at the top. The dialog box needs the checkbox **Use this storage destination exclusively for one of your customers** along with Example Co's user profile, which has no later opportunity to be set. You reach that dialog box from **Storage destinations** on this Data retention page of the Claude Console, through **Connect storage**.